**How do I get a link that sends my customer to the Verification Portal through the Claude API?**

Use the beta Create Action URL endpoint, which belongs to the Claude API's user profiles. You send a POST request to a path that includes the ID of the user profile in question:

```
POST /v1/user_profiles/{user_profile_id}/action_urls
```

Replace `{user_profile_id}` with the ID of the profile. The call creates an action URL, a link that sends that profile's end customer to the Verification Portal. The person the link is meant for is the end customer whom the profile represents. Keep in mind that this endpoint is part of the beta API.